**`items.capabilities.server_tools`**

`server_tools` is the capability object in the Anthropic Terraform provider's `anthropic_models` data source that reports on the web search and code execution server tools. It holds a read-only `supported` Boolean, true when the model supports at least one of the tools, and two nested attributes: `code_execution` for the code execution tool and `web_search` for the web search tool. A supported tool can still be rejected for your organization, for example when an admin has turned web search off.

```
items.capabilities.server_tools
  supported       (Boolean)
  code_execution  (Attributes)
  web_search      (Attributes)
```